Rehearsing interviews with an AI coach, writing application materials that still sound like the applicant, and approaching career development strategically with appropriate AI use are all skills a student can learn in one place. The same place covers thoughtful use of AI for exploring careers, building skills, searching for jobs and supporting applications. It is the Claude Academy lesson "AI in career planning," within the AI Fluency for Students course.